# Troubleshooting: a Claude plugin works but can't be published in Anthropic's directory

**Symptom.** Your Claude plugin loads and its skills run, yet the submission to Anthropic's directory is blocked or not accepted.

**Why it happens.** Loading a plugin and publishing it have different requirements. A plugin loads with no README and no license, but publishing needs both. Check the three items below.

**Check 1: Is there a README?** The directory displays the README as the description of your listing, and validation blocks a submission that lacks one. Write at least 40 words; words inside code blocks don't count toward that number, so a README made mostly of code samples can fall short. Cover three points: what the plugin does, how to use it, and what data it sends. A data section for an expense plugin could read:

```markdown
## Data

The plugin sends receipt details and report fields to your Example Corp
account through mcp.example.com. It stores nothing itself.
```

**Check 2: Is there a license?** No plugin is listed in the directory until it has one. Validation blocks the submission when both of these are missing: a `LICENSE` file in the plugin folder and a `license` field in `plugin.json`. Supplying one of them satisfies the requirement, for example:

```json
"license": "MIT"
```

**Check 3: Where is the manifest?** The manifest is the `plugin.json` file that identifies the plugin, and the directory accepts a plugin only when that file is at `.claude-plugin/plugin.json`. While you check, confirm that nothing else is inside `.claude-plugin/`. Items such as `skills/`, `commands/`, and `.mcp.json` go at the plugin's top level.